Claude reaches a user's Miro boards by way of the Miro MCP server, with OAuth used for the link. The piece that provides this connection is the Miro connector. It comes included with the Miro plugin for Claude Code, the marketplace plugin that lets Claude read board context, create boards and turn designs into code.